A platform engineer at a logistics company keeps her team's Anthropic organization in Terraform code. She wants that code to see which roles exist in the organization without anyone typing them in by hand.

The Anthropic Terraform provider, which manages an Anthropic organization and Claude Managed Agents resources as code, includes a data source for this called `anthropic_rbac_roles`. A data source reads information into a configuration, and this one returns RBAC (role-based access control) Roles as a list in its read-only `items` attribute.

```hcl
data "anthropic_rbac_roles" "all" {}
```

`terraform init` installs the provider for any configuration that uses `source = "anthropics/anthropic"`. That is the only official address, and a provider installed from any other address could read her Anthropic credentials. The provider is in public beta, so breaking changes may require updates to her configuration.